**Design note: Claude Desktop for Claude for Government on Windows virtual desktops**

*Background.* Claude Desktop manages a dedicated virtual machine on every Windows device it runs on. Cowork, the app's agentic workspace, executes Claude's shell commands inside that machine, and Advanced file analysis in Chat shares it. There is nothing for end users to install, but the device must be capable of starting it.

*Constraint.* On virtual desktop infrastructure (VDI), each Windows desktop is already a virtual machine. Claude Desktop's machine would therefore run inside another one, an arrangement called nested virtualization. It can start only where the hosting platform exposes nested virtualization to the desktops.

*Verification.* We test at the level of the pool. One desktop in each pool gets the Cowork readiness check, a check that verifies most of the virtualization requirements with no installation and no sign-in. The tester runs it with administrator rights so that it is able to read the service logon right.

*Availability rule.* Virtual desktop users receive Cowork and Advanced file analysis in Chat only where the check passes. A pass in one pool is not taken as evidence for another, because each pool gets its own test.

*Desktops that reset.* Some pools return each desktop to a clean state when the user signs out. For those pools there is one more requirement: keep each user's Windows profile.

*Summary of the design.*

- Confirm that the hosting platform exposes nested virtualization.
- Run the readiness check as an administrator on one desktop per pool.
- Limit the two features to users of passing pools.
- Keep Windows profiles on desktops that reset at sign-out.